During code review of a fitness-coaching app, someone notices that the request builder sends two beta values for changing tools mid-chat: `mid-conversation-tool-changes-2026-07-01` and `inline-tools-2026-09-15`. The author assumed that both were required, because the app reveals an already declared meal-log tool by reference and also defines new wearable-device tools in full.

On the Claude API, `inline-tools-2026-09-15` is enough for both. A change by value puts the whole tool definition in a `tool_addition` block inside an appended `role: "system"` message, while a change by reference points at a tool without defining it, as `tool_removal` does. The inline-tools header covers the two forms, so the app can stop sending `mid-conversation-tool-changes-2026-07-01` on those requests. The placement rules for tool-change messages are the same under either header, so the code that positions them needs no rewrite.